**Q: I'm about to escalate a Claude Enterprise MCP tunnel problem after the suggested fix did nothing. What should I gather so I only have to write once?**

Send your Anthropic account team the tunnel ID, the tunnel domain, the time of the failure, the output of the tunnel client's `doctor` command, and the log lines. Read through the log lines before you send them, because logs can hold sensitive data.

On Helm, this command produces the `doctor` output. Replace `<pod>` with the pod's name (one that isn't Ready, if the tunnel client never connects), and replace `mcp-tunnel` if your install uses another name:

```bash
kubectl -n mcp-tunnel exec <pod> -c tunnel-client -- \
  /tunnel-client doctor --config /etc/tunnel-client/config/tunnel-client-config.yaml
```